# Troubleshooting Claude Code from inside a session

**Symptom: Claude Code is using a lot of memory.**
Run `/heapdump`, whose full syntax is `/heapdump [--with-text]`. It writes a JavaScript heap snapshot and a memory breakdown to `~/Desktop`. On a machine without that folder, the output goes to your home directory. When you report the problem, attach the `-diagnostics.json` file and nothing else. Keep the `.heapsnapshot` file to yourself, since it can contain your full conversation and credentials.

**Symptom: `/heapdump` is missing from the `/` menu.**
This is expected. Claude Code hides the command from the menu, so type the whole name.

**Symptom: MCP servers failed or need authentication.**
The `/mcp` command manages MCP server connections and OAuth authentication. With no argument it opens an interactive list. To change connection state without the list, pass `reconnect`, `enable`, or `disable` followed by a server name or `all`:

```
/mcp reconnect all
/mcp disable <server>
```

The first line retries every server that failed or needs authentication. In non-interactive mode (`-p`), a bare `/mcp` prints a text summary of server status.

**Symptom: you need to check part of your setup.**
Four short commands cover common cases:

- `/ide` shows the status of IDE integrations and manages them.
- `/hooks` displays hook configurations.
- `/keybindings` opens your keyboard shortcuts file.
- `/help` shows help and the available commands.